When a race weekend ends, an esports league's back end opens an agent session and then makes a second request to assign a standings report. The developer would like one request, and wonders whether it could also carry a separate goal for a highlights summary.

Claude Managed Agents (beta) allows the first wish only. An outcome, meaning a task plus a rubric for a grader, can be seeded at creation by placing the `user.define_outcome` event in `initial_events`. It is the same event under the same rules, in one round trip.

```python
session = client.beta.sessions.create(
    agent=AGENT_ID,
    environment_id=ENVIRONMENT_ID,
    initial_events=[{
        "type": "user.define_outcome",
        "description": "Compile the weekend standings report",
        "rubric": {"type": "text", "content": RUBRIC_MD},
    }],
)
```

The array in this Python call may hold only one `user.define_outcome`. Adding the highlights goal as a second one rejects the entire create with a 400.